# Incident review: a fix that moved the text but kept the error

**Context.** A build assistant uses async tools in the Claude Messages API. Its test-runner tool first returns a `tool_result` with `status: "running"`, and after Claude's next response it sends a *late result*, a further `tool_result` for the same call, with the test output.

**Symptom.** Requests started failing with `` `tool_result` blocks must come before other content ``. The assistant had begun adding a line of text, "Tests finished", at the top of the message that carried the late result.

**First attempt.** An engineer pulled the text out of that message and gave it a `user` message of its own, one position earlier:

```text
assistant [ text ]
user      [ text "Tests finished" ]
user      [ tool_result (late, status "completed") ]
```

The error came back unchanged.

**Why it failed.** Adjacent `user` messages don't stay separate: the API merges them. Once merged, the turn still began with "Tests finished" and the late result still came second. Splitting had changed the message count and left the order as it was.

**What the diagnosis missed.** The engineer examined only the message containing the result, saw that the `tool_result` now led it, and stopped. This error calls for a look at two places, the late result's own `user` message and any `user` message directly in front of it, and the repair follows from which one holds the content.

**Resolution.** With the text now in a standalone message ahead of the result, two repairs were open: relocate it to follow the results, or delete it. The line repeated what the test output already said, so the team deleted it:

```text
assistant [ text ]
user      [ tool_result (late, status "completed") ]
```